To stand up Anthropic's agent for auditing LP (limited partner) statements as a Claude Managed Agent, two environment variables must be set before the deploy script runs: `ANTHROPIC_API_KEY` and `NAV_MCP_URL`.

```bash
export ANTHROPIC_API_KEY=sk-ant-...
export NAV_MCP_URL=...
../../scripts/deploy-managed-agent.sh statement-auditor
```

The script `deploy-managed-agent.sh` uploads skills, creates leaf workers and calls `POST /v1/agents` with the resolved config. Anyone looking for sample steering events will find them in `steering-examples.json`. These commands belong to the Statement Auditor template (`statement-auditor`) in the GitHub repository anthropics/financial-services.